Returns that competitors find hard to replicate are what Anthropic said the leading enterprises were seeing from AI. By its account, these companies put their institutional knowledge into systems that compound over time, and they build agentic AI into employees' work, into the running of processes, and into the range of products they can offer. Anthropic made these claims on April 30, 2026, in its article "Building AI agents for the enterprise."